**My deploy script needs the agent ID after syncing files with `ant apply`. Do I have to list agents and grep?**

Skip the grep. `ant apply`, the `ant` CLI command that syncs Managed Agents resources from files, writes the IDs to `claude-lock.json`. The `resources` object in that file has one key per file, spelled as the path the plan prints, and each entry carries the ID in its `id` field:

```sh
AGENT_ID=$(jq -r '.resources["./agents/summarizer.md"].id' claude-lock.json)
ENV_ID=$(jq -r '.resources["./environments/cloud.yaml"].id' claude-lock.json)
```

Copy the key from the plan output, including the leading `./` shown here. The first run writes the lockfile in the directory where you run the command, so run it from the repo root and commit the file.